The brief-section-drafter skill in Anthropic's claude-for-legal litigation-legal plugin applies a test to parentheticals, the short notes in parentheses attached to citations, in a brief's argument section. Its rule is that "Parentheticals earn their space." Claude is told to keep a parenthetical only when it adds something that the citation alone does not convey. One that adds nothing beyond the cite is to be cut.